**The usage analysis a colleague mentioned isn't available yet**

At a conference, an IT administrator for an architecture firm hears that Claude can analyze a team's usage and write up the work, costs and friction. Back at the office, he finds that nobody in his organization has been able to run such an analysis, and he wonders whether something is broken.

The feature is called smart reports, and two conditions explain most of this. Smart reports are available on Claude Enterprise plans, so the firm needs that plan. They are also off by default, which means they must be turned on in the organization's settings before anyone can use them. If the firm is on Enterprise and uses customer-managed encryption keys (CMEK), a HIPAA configuration, or a hybrid deployment that runs inference on its own cloud provider, smart reports can't be used at all.